**Q: My Zoom web meeting embed is broken and I'm about to lose an afternoon in the debugger. Does the Zoom plugin for Claude have a quick checklist I can run first?**

Yes. The Zoom plugin, found under `partner-built/zoom-plugin` in Anthropic's knowledge-work-plugins GitHub repository, includes a file called RUNBOOK.md titled "Meeting SDK Web Client View 5-Minute Preflight Runbook". Its opening instruction is "Use this before deep debugging." It is aimed at integrations built on the Zoom Meeting SDK's Web Client View. The file sits at `partner-built/zoom-plugin/skills/meeting-sdk/web/client-view/RUNBOOK.md` and works through the integration surface, credentials, lifecycle order, event and state handling, cleanup and upgrades, some quick probes, and a short decision tree for common failures.